**Capping spend on a session nobody is watching**

An overnight job on self-hosted Claude Managed Agents 0.20.0 has no reply count to halt it if its turn uses sandbox tools or custom tools. Those turns continue past 500 model replies, and spending can keep rising while no one is present. Every session that runs unattended should have its own cap. That cap is a session budget, whose amount you state in cents.